`GET /meetings/{meetingId}/recordings` returns the cloud recordings of one specific Zoom meeting, identified by the `{meetingId}` in the path. The Zoom plugin in Anthropic's knowledge-work-plugins repository documents it in its REST API recordings reference under the heading Get Meeting Recordings.

```bash
GET /meetings/{meetingId}/recordings
```